`error.details.error_code` is the field in the response body that holds an endpoint-specific error code from List Connectors (`GET /v1/organizations/connectors`) in the Claude API. The code `too_many_connectors`, sent with HTTP status 400, appears there. List Connectors can also return the general HTTP errors that apply to any method. The endpoint lists Connectors, which are remote MCP servers added for an organization's members. It is in beta for Claude Enterprise organizations only, and is unavailable to Claude Platform (Claude Console) organizations or those with HIPAA readiness enabled.